Item by item, or page by page? That is the choice when reading a paginated Claude API list, such as message batches, with the Anthropic C# SDK. Code that wants every result across all pages uses auto-pagination, provided by the `Paginate` method. Code that wants to control when the next page is requested uses manual pagination, built from the `Items` property and the `HasNext` and `Next` methods.

```csharp
var page = await client.Messages.Batches.List();

foreach (var item in page.Items) { Console.WriteLine(item); }
if (page.HasNext()) { page = await page.Next(); }
```